**I'm writing up an inventory of the plugins our team has added to Claude. I assumed the Anthropic Economic Index one was a single search tool. Can you confirm?**

It isn't a single tool. The Anthropic Economic Index plugin, which gives read-only access to the public dataset on how Claude is used, has nine tools:

- `econ_index_get_dataset_overview`
- `econ_index_get_global_usage`
- `econ_index_list_countries`
- `econ_index_get_usage_by_country`
- `econ_index_list_subregions`
- `econ_index_get_usage_by_subregion`
- `econ_index_get_occupation_usage`
- `econ_index_list_top_work_tasks`
- `econ_index_compare_regions`

Every name starts with the prefix `econ_index_`, followed by a verb: five use `get`, three use `list`, and one uses `compare`. For your inventory, record nine tools under this one plugin.